**Three controls that disable Claude Code prompt suggestions**

The **Prompt suggestions** toggle in `/config`, the `promptSuggestionEnabled` setting, and the `CLAUDE_CODE_ENABLE_PROMPT_SUGGESTION` environment variable can each fully disable the prompts that Claude Code suggests in the input box. Turn the toggle off, set `promptSuggestionEnabled` to `false` in your settings file, or set the variable to `false`:

```bash
export CLAUDE_CODE_ENABLE_PROMPT_SUGGESTION=false
```

The environment variable takes precedence over the setting.